Teams that wanted to see every layer of a code review process, learn where humans stay in the loop, and bring the same practices home were offered a one-hour Anthropic session on those subjects. Anthropic set it for noon to 1:00 PM PT on November 18, 2026, with Morgan Westlee Lunt, PM on Claude Code, leading it. The webinar's title is "How the Claude Code team does code review."